Sellers who want to ask questions about how their store is performing, and to run operations through an internal AI agent, have a dedicated agent type in Anthropic's commerce repository. Its skill set spans sales analytics and insights, catalog and inventory management, promotions, campaign management, and personalization and memory. The Claude commerce agent blueprint calls these internal agents merchant agents.